# A read-only inventory of Claude Tag with Terraform data sources

An organization can survey its Claude Tag deployment using data sources, without declaring any resource that would manage or clear settings.

**Access.** The Claude Tag API is a beta open only to Claude Enterprise organizations. The provider needs that organization's ID and one of its Enterprise Admin API keys:

```hcl
provider "anthropic" {
  organization_id = var.enterprise_organization_id
}
```

If the key belongs to some other organization, the organization pin stops the provider. The `experimental-claude-tag-2026-10-21` beta header is sent automatically.

**What is set up?** `anthropic_beta_claude_tag_slack_workspaces` lists the workspaces that are set up, and `anthropic_beta_claude_tag_slack_channels` lists the channels set up in one workspace.

**Which Claude Tag object matches this Slack ID?** The singular data sources `anthropic_beta_claude_tag_slack_channel` and `anthropic_beta_claude_tag_slack_workspace` take `find_one_by`, which starts from Slack's own IDs and yields the `slch_` or `slws_` ID.

**What actually applies there?** Those two data sources report what is stored on the channel or workspace. With `include_inherited = true` they report the effective settings after inheritance, the better view for asking which `model` or `enabled` value is in force.

**Which Bundles are attached?** `anthropic_beta_claude_tag_bundles` returns the organization's Bundles and `anthropic_beta_claude_tag_bundle` returns one. A Bundle target is the attachment of a Bundle to a channel or workspace; `anthropic_beta_claude_tag_bundle_targets` lists a Bundle's targets and `anthropic_beta_claude_tag_bundle_target` reads one. If the survey reveals a missing attachment, the resource named `anthropic_beta_claude_tag_bundle_target` adds it. A missing Bundle can be created in claude.ai, since no resource creates one.